# Decision Guide: Disable, Edit or Delete a Hookify Rule

Rules in the hookify plugin, published in Anthropic's anthropics/claude-plugins-official repository, are stored as markdown files matching `.claude/hookify.*.local.md`. Each file has an `enabled` field in its frontmatter. The right way to change a rule depends on what you want to happen to it.

**You want to switch a rule off or back on, and keep it.** Use the configure command, defined in `plugins/hookify/commands/configure.md` and described as "Enable or disable hookify rules interactively". It works on rules that already exist. For every rule you select, it instructs Claude to take the current state from the option's label and reverse it. Claude is to read the rule file, then use the Edit tool to turn `enabled: true` into `enabled: false` or the opposite, whether or not the value is quoted.

**You would rather change the file yourself.** The `.claude/hookify.*.local.md` files can be edited by hand.

**You want the rule gone for good.** Delete that rule's `.local.md` file. Toggling only rewrites the `enabled` value, so deletion is the route to permanent removal.

**You are not sure which rules you have.** Run this command to see every configured rule:

```
/hookify:list
```

**You are wondering whether to restart afterward.** There is no need. Enabling or disabling a hookify rule applies at once, on the very next tool use.